Finding nothing wrong in an AI vendor's acceptable use policy (AUP) says little about the vendor's own rights, because such a policy lists the customer's restrictions and leaves unstated what the vendor is allowed to do. The data use and liability terms still have to be read. This caution is one of the practical notes in the `vendor-ai-review` skill, part of the `ai-governance-legal` plugin in Anthropic's claude-for-legal repository.